Lena's market research team hands Claude long tasks, leaves for lunch, and returns to find it paused on a request to fetch a web page. She asks the administrator whether tasks can simply keep going.

In Claude Desktop on 3P (third-party mode), the boolean key `skipApprovalsEnabled`, available since version 20.3155.0, allows the "Skip all approvals" mode. In that mode Claude uses tools, edits files and fetches web pages in tasks without asking. The key is off by default, and the mode can put organizational data at risk, which the administrator weighs before setting it to `true`.

Some limits remain. Blocked tools stay blocked, and tools that the organization set to `ask` still ask. Code sessions do not use this key. `disableBypassPermissionsMode`, or a ban on bypass mode in Claude Code's managed settings, turns the mode off.